**Recording a liquid handler transfer as one ASM measurement**

When a liquid handler aspirates from one well and dispenses into another, the Allotrope Simple Model (ASM) output should hold one measurement for the pair, with source fields and destination fields giving the two locations:

```json
{
  "measurement identifier": "TRANSFER_001",
  "sample document": {
    "source well location identifier": "1",
    "destination well location identifier": "2",
    "source well plate identifier": "96WP001",
    "destination well plate identifier": "96WP002"
  },
  "aspiration volume": {"value": 26, "unit": "μL"},
  "transfer volume": {"value": 26, "unit": "μL"}
}
```

This pairing is what the instrument-data-to-allotrope skill's Field Classification Guide, in the bio-research plugin of anthropics/knowledge-work-plugins, prescribes in place of a field it says not to use: "transfer type".